After a move, a researcher may find their chats and files in place while the link to remote compute is missing. That's expected, because certain connections have to be configured afresh, and remote compute may first require an admin's approval. Whether project memory arrives depends on the organization: it can travel along, except where HIPAA compliance is enabled. This is how projects behave when they're brought from the standalone Claude Science app into Claude Science in Claude.